During a rushed deploy, an engineer at a landscaping-quote service force-kills the process that runs her agent's tools. The replacement starts cleanly, but the next job fails, and the log reads `something already exists at the memory store's path`.

This is a known symptom in Claude Managed Agents (beta) when the environment is self-hosted. The SDK worker (Python, TypeScript or Go) downloads each attached memory store into a directory at `/mnt/memory/<store-name>/`. A killed worker leaves that directory behind, and the next worker finds the path occupied.

The fix is to remove the directory that the log names. Deleting it has a cost: any edits inside it that had not yet synced to the store are lost. For later deploys, she can stop the worker with a signal that its entrypoint turns into cancellation instead of a kill, so the final upload still runs.